A custom skill for Claude loads quickly, and leaves more of the conversation free for the real task, when its long, occasionally needed content sits in separate files. Claude leaves those files closed until a step requires them, so a brand skill's voice and tone rules get read only at the wording step. One file behaves differently: Claude reads every line of it on each load. That file is `SKILL.md`, which should point to the separate files and not contain their lengthy material.